Three of Elena's four conveyor drive options lost, each in a different way, and a colleague who favored one of them will be in the review. She needs to explain every loss briefly and fairly.

The trade-study-report skill in Claude for Manufacturing has the decision memo state a cause for each non-winning option, in one of three forms:

- If the option was disqualified for violating a hard requirement, the memo names the constraint.
- If it never won under any plausible weighting of the criteria, the memo says so, per the sensitivity analysis.
- If it won under some weightings but not the stated one, the memo names where it does win.

The third form lets a reviewer who weights things differently see that the option was not ignored. Elena's colleague can read why his drive lost without re-deriving it from the table.